A developer building an inventory tool for a chain of bike shops has chosen Ruby and wants to add Claude to it. Short snippets from forum posts leave her guessing about how the pieces fit into a program that actually runs.

The Anthropic SDK repositories on GitHub cover this need. Each one ships runnable programs under its `examples/` directory, and those programs show the exact syntax for that language. For her project the place to look is `examples/` in `https://github.com/anthropics/anthropic-sdk-ruby`.

A teammate working in another language would do the same in a sibling repository under the `anthropics` organization: `anthropic-sdk-python`, `anthropic-sdk-typescript`, `anthropic-sdk-java`, `anthropic-sdk-go`, `anthropic-sdk-csharp`, `anthropic-sdk-php` or `anthropic-sdk-rust`. All of them have an `examples/` directory, so she can start from working Ruby code and adapt it to the inventory tool.